`credentials=WorkloadIdentityCredentials(...)` configures the Anthropic Python SDK client to authenticate an Azure workload by exchanging a Microsoft Entra token. `identity_token_provider` takes a function that returns the token string. This version runs on a VM or VM Scale Set, with `<APP_ID>` standing for the audience app registration's client ID:

```python
import os

import anthropic
import requests
from anthropic import WorkloadIdentityCredentials


def fetch_entra_token() -> str:
    response = requests.get(
        "http://169.254.169.254/metadata/identity/oauth2/token",
        headers={"Metadata": "true"},
        params={"api-version": "2018-02-01", "resource": "api://<APP_ID>"},
        timeout=5,
    )
    response.raise_for_status()
    return response.json()["access_token"]


client = anthropic.Anthropic(
    credentials=WorkloadIdentityCredentials(
        identity_token_provider=fetch_entra_token,
        federation_rule_id=os.environ["ANTHROPIC_FEDERATION_RULE_ID"],
        organization_id=os.environ["ANTHROPIC_ORGANIZATION_ID"],
        service_account_id=os.environ["ANTHROPIC_SERVICE_ACCOUNT_ID"],
        workspace_id=os.environ.get("ANTHROPIC_WORKSPACE_ID"),
    ),
)

message = client.messages.create(
    model="claude-opus-5-6",
    max_tokens=1024,
    messages=[{"role": "user", "content": "Hello from Azure"}],
)
```